The integration modernization sample scenario in Anthropic's Code Modernization Playbook follows a logistics company that uses Claude Code to move from FTP file exchange to a REST API. The playbook lists three benefits of that move. Integration errors drop because of structured validation. Tracking becomes real-time through WebSocket connections, replacing the delays of FTP. Backward compatibility is maintained by a CSV batch upload endpoint, so the legacy CSV format is still accepted.